**Some users never had the option to approve**

Not every failed Sign in with Claude (beta) attempt reflects a choice. One person clicks decline, while another is unable to approve the request at all. A page that blames the user for cancelling would be wrong for the second person. The safe response is to stop and state that the sign-in didn't complete, whenever the callback includes an `error` parameter. Both of these people return to the redirect URI with the same value, `error=access_denied`.